Summarizing a dataset with 2 million input tokens and 1 million output tokens comes to $28 at batch rates of $4 and $20 per million tokens, or $35 at rates of $5 and $25. On Claude's Message Batches API, which runs requests asynchronously, the cheaper pair belongs to Claude Fable 5.2 and the limited-availability Claude Mythos 5.2. The higher pair applies to four models: Claude Fable 5.1, Claude Fable 5, and the limited-availability Claude Mythos 5.1 and Claude Mythos 5.